Null values for `session_id`, `ended_at`, `archived_at` and `error`, an empty `outputs` array, and zeros for `input_tokens`, `output_tokens`, `cache_read_input_tokens` and `cache_creation_input_tokens` under `usage` are what a create call returns for a memory-curation job in Claude Managed Agents. The same response includes `type`, `id`, `inputs`, `instructions`, `created_at`, and `model` as an object like `{"id": "claude-opus-5-6"}`, with `status: "pending"`. This object is the full `dream` resource; Dreams are a research preview on the Claude API.